**Daily brief quickstart: setup order**

The Daily brief quickstart for Claude Managed Agents is set up in this order:

1. Create the Slack app through the one-click link and get its bot token.
2. Get a GitHub read-only token.
3. Fill in `.env`.
4. Run `agents/setup.sh`.
5. Write `preferences.md` and run `scripts/seed-preferences.sh`.
6. Run `scripts/run.sh`.
7. Unpause the deployment.

The project's CLAUDE.md tells Claude to walk the README's Quickstart in order.